A "Pending redaction log" is what the `root-cause-capa` skill in Anthropic's Claude for Manufacturing plugin has Claude emit when someone asks for content to be removed from the customer-facing pack while that pack is still blocked and no redaction diff exists yet. It holds the same entry that the diff would hold: who asked, what they asked to remove, and any refusal with its reason. The diff itself, the reviewable record of changes between the internal 8D report and the customer version, lists every removal request, refused ones included.